Plan mode keeps its blocks wherever Claude Code runs without an interactive terminal. That includes non-interactive runs with `-p`, Agent SDK sessions, and conversations in the VS Code extension's chat panel. In those places, the `--allow-dangerously-skip-permissions` flag makes `bypassPermissions` mode selectable later. This differs from interactive terminal sessions with bypass permissions available, where Claude can edit files in plan mode without a prompt.